A product manager at a travel company, Aisha already talks through feature ideas with Claude. She is now weighing several layouts for a booking page and would like her design research to happen in the same place, with access to references from other products.

The Mobbin connector, listed in the Claude marketplace, addresses this. Mobbin is a platform of UI (user interface) and UX (user experience) design references covering mobile apps, web apps and websites, and the connector links it with Claude. The listing states the purpose directly: "Connect Mobbin with Claude to better research and explore UI & UX design ideas." To set it up, Aisha goes to the listing at https://claude.com/marketplace/plugins/mobbin-connector and selects "Add to Claude", which opens in a new tab.